**Q: Public MCP server, no tunnel. What are the ways to connect Claude?**

There are three direct routes to a Model Context Protocol (MCP) server that is reachable from the internet:

1. The Messages API MCP connector
2. The Claude Managed Agents MCP connector
3. A custom connector in claude.ai

Each name tells you where the connection is used: the Messages API, Claude Managed Agents, or claude.ai. All three apply when the server is already on the internet. For a private server that can't have a public endpoint, use an MCP tunnel, a feature that gives Claude a path into your network. Tunnels are available in Claude Enterprise and in research preview on Claude Platform.